Spending less than Seedance 2.0 R2V (reference-to-video) costs in the QuickDesign CLI means giving up some features. The QuickDesign skill describes a model that undercuts Seedance 2.0 R2V on price at most clip durations but lacks a reference grammar like `@Image1`, lacks any primitive for keeping audio continuous between segments, and cannot produce a native voice as good as Seedance's. The model making that trade is Kling 3 Pro, slug `kling-3-pro`.